**We haven't upgraded: our batch jobs use Claude Opus 4.7, Sonnet 4.6 and Fable 5. What are we paying, and would Opus 4.8 change it?**

Moving from Opus 4.7 to 4.8 leaves the listed rate unchanged. On the Batch API, which processes requests asynchronously at half the standard token prices, Claude Opus 5, 4.8, 4.7, 4.6 and 4.5 all cost $2.50 input / $12.50 output per million tokens. Claude Sonnet 4.6 costs $1.50 / $7.50. Claude Fable 5 costs $5 / $25, a rate it shares with Fable 5.1 and with Mythos 5.1 and Mythos 5. Those two Mythos models have limited availability, only for organizations verified through Anthropic's verification programs.